Three rules shape how a self-hosted Claude Managed Agents server identifies the SMTP server that delivers its risk detection alerts. First, the value is a bare hostname or IP address, so `smtp.example.com` fits and `smtp.example.com:587` doesn't. Second, the certificate of the SMTP server has to match the value. Third, a Docker Compose deployment uses the full hostname. The setting that follows these rules is required and has no default. Its name is `mail.host`, and its environment variable is `CMA_MAIL__HOST`.